The Compliance API Activity Feed could record account-level activities for members on unverified email domains until about 17:00 UTC on November 13, 2026. Account-level activities belong to a member's account and have a `null` `organization_id`. The feed now records them only for domains that the parent organization has verified, but entries captured for other domains before the cutoff stay in the feed.